A name that appears on a Schwab money-movement instruction identifies that instruction's payee, and Claude may not treat it as the beneficiary of the account. According to the Claude for Financial Advisors plugin's rules for reading Schwab, no account beneficiaries are reported by Schwab at all. Each beneficiary field therefore receives fixed wording in place of a name: "— not available (Schwab doesn't report account beneficiaries)".